**ID fields on `ccr_agent_proxy_rule_` events**

`rule_id` holds a domain entry's `id` on each Claude Tag `ccr_agent_proxy_rule_` event for that entry in the Activity Feed, and a domain entry's event leaves `injected_credential_id` unset. `injected_credential_id` holds a Bundle credential's `id` on `ccr_agent_proxy_rule_created` and `ccr_agent_proxy_rule_updated` events for a credential. `cascade_trigger_credential_id` holds the credential's `id` on `ccr_agent_proxy_rule_deleted` when the credential was deleted with the Claude Tag API, which is in beta for Claude Enterprise organizations only.